**`nextCursor` in `skills/list` responses**

`nextCursor` can appear in a response to `skills/list`, the discovery method of the Model Context Protocol (MCP) Skills extension. When it is present, the client passes its value as `params.cursor` in another `skills/list` request to retrieve the next page. The `skills/list` operation supports caching as well as pagination.